An internal DevOps helper keeps notes between chats so that engineers need not repeat themselves. One engineer asks for it to remember a deployment token as well, along with the on-call staff's phone numbers.

The helper uses the Claude API memory tool, a client-side tool with which Claude keeps files in a `/memories` directory that persist between sessions. The token has to stay out: memory files must never store API keys, passwords, tokens or other secrets.

The phone numbers are a different case. They are personally identifiable information (PII), which calls for caution. Before persisting user data in memory files, the developer should check data privacy regulations such as GDPR and CCPA. Notes that hold neither secrets nor personal data, such as the team's branch-naming convention, are the kind of content the helper can keep.